During long Zoom planning calls at a construction firm, the automated recorder drops out, comes back a few times and then quits for good. The firm's systems administrator wants it to last through the whole meeting.

The Zoom plugin's Meeting SDK Bot (Linux) guide describes this symptom, a bot that reconnects multiple times and then gives up, and offers four steps. First, increase `reconnect_max_attempts`, the limit at which the bot stops trying, for example to 5 instead of 3. Second, if the network is slow, increase `reconnect_base_delay_ms`, the starting wait that the bot's exponential backoff doubles on each attempt. Third, check the server's network stability.

The fourth step concerns the machine itself: monitor CPU and memory usage, because insufficient resources can cause disconnects.